Whether an inbound demand, subpoena or new matter rates as high, medium or low risk, and what triggers escalation, is recorded under risk calibration. Which party the user represents (plaintiff, defense or mixed) falls under side, along with posture nuances like commercial plaintiff, class action defense or regulatory enforcement defense. Whether the user works as in-house counsel, outside counsel, solo or in a clinic is stored as practice role. These are three groups in the practice profile kept by the litigation-legal plugin of Anthropic's claude-for-legal GitHub repository.